`recording:read:admin` is the Zoom classic OAuth scope described as "View all user recordings". The Zoom plugin's `classic-scopes.md`, in Anthropic's knowledge-work-plugins repository, associates seven APIs with it: Get a meeting transcript, List all recordings, Get meeting recording settings, Get registration questions, List recording registrants, List archived files, and Get archived file statistics.